**`ClaudeSDKClient.receive_response()` and its last event**

`receive_response()` is the `ClaudeSDKClient` method in the Python Claude Agent SDK that yields the events of a run as they arrive. It guarantees that `ResultMessage` is the final event yielded. Once the events are gathered into a list, the last element therefore holds the answer in `.result` and the session ID in `.session_id`. In this snippet, `options` is a `ClaudeAgentOptions` object.

```python
async with ClaudeSDKClient(options=options) as client:
    await client.query("Lunch with Acme, $47")
    messages = [m async for m in client.receive_response()]

answer = messages[-1].result
session_id = messages[-1].session_id
```